**Will tasks and scheduled tasks just prompt someone for approval when Auto mode can't get a review?**

They won't prompt anyone. This applies to Claude Desktop 19.9903.1 or later on an LLM gateway, after Claude Code's built-in safety check ends for all organizations on February 16, 2027. When a task, or a scheduled task in either tab, would have switched to the built-in check with a card or notice, Claude Desktop refuses the actions that need a review, and no approval request goes out.

In a task, every shell command in Auto mode is among the refused actions. Should Claude keep attempting actions that need a review, the task's turn stops, or for a scheduled task, the run stops.